A better win rate than bidding prime is often available through a channel small businesses consistently under-work, according to the `opportunity_sources.md` reference in Anthropic's grant-rfp-writer skill (Small Business plugin). The channel exists because large prime contractors have obligations to subcontract to small businesses, and they publish the resulting opportunities. The reference lists it under federal contracting as prime contractor subcontracting pages.